**Getting the model's next conversational turn from the Claude API**

To have a model continue a conversation through the Claude API, an application supplies the conversation as a structured list of input messages. Text, images, or a mix of the two may appear in that list, and the model generates the message that comes next. Anthropic's API reference calls this operation Create a Message, and it is reached with this request line:

```
POST /v1/messages
```